**The `/model` search box in Claude Code**

The `/model` command in Claude Code gained a search box in version 2.1.334, released on December 1, 2026. The box shows up only when the model list holds more than 25 models. Text typed into it is matched against model names and against model IDs, so either one can locate an entry. To use `s` or the number keys while the search box is present, press ↓ first.